The ThunderPhone connector for Claude includes testing features for AI phone agents that have not yet gone live. It can generate test scenarios, run simulated calls against a draft of the agent, and return results for each scenario. The user reads those per-scenario results before the agent on the ThunderPhone voice AI platform starts taking or placing real calls.